**`evaluation.py` from mcp-builder won't connect to my server. What should I check?**

The checks depend on the transport, according to the evaluation guide of the mcp-builder skill in Anthropic's anthropics/skills repository. For STDIO, where `scripts/evaluation.py` launches the MCP server itself, verify that the command and arguments are correct; these are the values passed to `-c` and `-a`. For SSE or HTTP, where the script connects to a server that is already running, check that the URL is accessible and that the headers are correct; these come from `-u` and `-H`. The guide also advises ensuring that any required API keys are set in environment variables or headers.